Knitters who buy a designer's patterns can ask a Claude API chatbot for help. The designer uses her own abbreviations and an unusual cast-on, yet the bot sometimes explains the conventional method instead of hers. The developer has been patching this with a growing list of "do not say" lines.

External knowledge restriction replaces that list. It is an advanced technique for reducing hallucinations, meaning output that is false or inconsistent with the given context: the prompt explicitly tells Claude to use only information from the provided documents and not its general knowledge.

```text
<documents>
{{PATTERN}}
</documents>

Answer using only information from this pattern.
Do not use your general knowledge.
```

It suits any case where the supplied material is the sole authority, and permission to say "I don't know" covers questions the pattern leaves open. Errors become rarer, though they are not ruled out.